**Admin API automation stops short of key provisioning**

Admin API scripts can automate much of onboarding for a Claude Console organization, including invites and workspace access. Provisioning new API keys is a task they can't cover, because keys are created in the Claude Console. For keys, the Admin API is limited to reading, renaming and changing the status of ones that already exist. A provisioning workflow therefore includes a Console step wherever it needs a fresh key.